Claude Tag, Anthropic's product for using Claude in Slack, ran about 20 search variants across several channels and the wider workspace when Steph Soderborg asked it to find requests for an upcoming feature. Anthropic's product-feedback hub blocked its direct access, so Claude surfaced hub items through Slack cross-references instead. It also folded in a first-pass list that another internal assistant had posted and deduplicated the two, according to the company's August 28, 2026 article.